A platform team lead watches the number of changes waiting to merge climb through the afternoon before a release cutoff. He can't tell whether something broke or everyone simply submitted at once.

The first check in the On-Call Kit's fictional example merge-queue reference (Anthropic's anthropics/oncall-kit repository) separates the two cases by reading depth, the count of waiting pull requests, alongside throughput. Depth growing with normal throughput is an arrival wave. Depth growing with falling throughput is a real stall. The example query compares both measures over the last 6 hours with the previous day:

```
(query: {{metrics}} → mq.depth, mq.merges_per_hour, last 6h vs yesterday)
```

`{{metrics}}` is a capability placeholder, not a vendor. The kit's skills name no specific vendor, and a generated file, `STACK.md`, maps each capability to the tool his channel actually has connected.